# Checklist for code that logs beta Messages API usage

Code that records `BetaUsage`, the usage object of the Claude beta Messages API, can be reviewed against these points.

- **Null handling.** Only `input_tokens` and `output_tokens` are plain numbers that cannot be null. The remaining fields are nullable: `cache_creation`, `cache_creation_input_tokens`, `cache_read_input_tokens`, `fallback_credit`, `inference_geo`, `iterations`, `output_tokens_details`, `server_tool_use`, `service_tier` and `speed`.
- **Per-iteration shape.** `iterations` lists usage for each sampling iteration. A `BetaMessageIterationUsage` entry has `type: "message"` along with `input_tokens`, `output_tokens`, `cache_creation` and `model`, which is a `Model` or null. Its `cache_creation_input_tokens` and `cache_read_input_tokens` are numbers with a default of 0, unlike the nullable top-level fields of the same names.
- **Billed output.** Treat `output_tokens` as the authoritative, inclusive billing total. Store `output_tokens_details` (`BetaOutputTokensDetails` or null) as read-only observability data, such as the share of billed output spent on internal reasoning that may have been summarized before being returned.
- **Region.** `inference_geo` is a string or null naming the geographic region in which inference was performed.
- **Server tools.** `server_tool_use` (`BetaServerToolUsage` or null) reports how many server tool requests were made.
- **Compaction threshold.** Compaction is the server-side request that summarizes a context being closed. Its default trigger is an input-token trigger of 150,000 tokens unless configured otherwise. While such a trigger applies, each `compaction` entry in `iterations` marks a context that had reached that threshold or more. The context can overshoot it by the final iteration's output and tool results.